The App Attest flow for the Claude API runs the first time an iOS or macOS app uses Claude on a device. It has three steps: the app requests a challenge from Anthropic, attests the device with Apple's `DCAppAttestService`, and exchanges the verified attestation for an access token. The Claude for Foundation Models Swift package, in beta, performs all three automatically and requests new tokens as old ones expire. The developer writes no attestation code.